**The operational log and upstream error text in the Claude apps gateway**

The operational log is where the Claude apps gateway records the full error text from upstreams other than `provider: anthropic`. Those providers can name your account IDs, role ARNs, and project IDs in their errors. For any status apart from `400` and `413`, the developer sees generic per-status copy, for example `upstream rate limit exceeded` on a `429`. An Anthropic API upstream is handled differently: its error body reaches the developer unchanged.